**To keep runs moving, my handler approves every paused tool call. The Python setup for Claude Managed Agents is below. Any problem?**

```python
agent = client.beta.agents.create(
    name="MCP Agent",
    model="claude-opus-5-6",
    mcp_servers=[
        {"type": "url", "name": "my-tools", "url": "https://my-mcp-server.example.com/sse"},
    ],
    tools=[
        {
            "type": "agent_toolset_20260401",
            "default_config": {"enabled": True, "permission_policy": {"type": "auto"}},
            "configs": [
                {"name": "web_fetch", "enabled": False},
                {"name": "web_search", "enabled": False},
            ],
        },
        {"type": "mcp_toolset", "mcp_server_name": "my-tools"},
    ],
)
```

The agent itself is fine: it combines `agent_toolset_20260401`, with `web_fetch` and `web_search` disabled, and an MCP toolset. The handler needs to change. The `auto` permission policy in `default_config` means a call can stop and wait for your approval, and replying `allow` to all such calls is something no run should do. When a person is watching, let them decide. When nobody is, reply `deny`.